**Q: A host app sends Claude Code its own list of blocked plugin marketplaces. Does that overwrite the blocklist we manage?**

No, the two lists add up. A `blockedMarketplaces` blocklist supplied through parent settings (the settings an app passes when it launches Claude Code) passes the parent-settings filter even when all five `allowManaged*Only` locks are set. Claude Code adds its entries to any blocklist that a managed source defines, so your entries stay and the host's entries join them. The key is let through because a blocklist can only restrict further. This behavior requires Claude Code v2.1.282 or later.